**Tuning reasoning and speed on Claude without changing data eligibility**

*We change `effort`, `thinking` and `speed` per request. Must I track which combinations remain eligible?*

There is little to track. In the Claude Messages API, thinking (`thinking`), adaptive thinking, effort (`effort`) and fast mode (`speed: "fast"`) are each eligible for zero data retention (ZDR) and for HIPAA readiness. Fast mode runs on the same `/v1/messages` endpoint with faster inference, and ZDR applies regardless of the speed setting.

Watch two things. Thinking titles (`display: "titles"`, a beta) are ZDR eligible but not HIPAA eligible. Under Legacy ZDR, eligibility extends to a Covered Model, one that otherwise requires 30-day retention, only if your organization qualifies to use that model under the arrangement.